**Feeding Claude's answer into a database row**

An inventory tool extracts product details with Claude and inserts them into a table with fixed columns. Every reply has to be JSON that validates against the tool's schema, or the insert fails. Describing the format in a system prompt doesn't guarantee how a response starts, so the code would still need to check the text. For JSON that is guaranteed and schema-validated, the Claude Messages API feature to use is structured outputs.